# Worked example: a Claude Opus 5.6 thread meets a refusal

An agent on the Claude API runs a message thread (beta) on `claude-opus-5-6`. The thread stores the conversation server-side, and each request carries `fallbacks` that list Claude Opus 5.5.

Midway through, Claude Opus 5.6 refuses a continue request. Suppose the API cannot rebuild the stored conversation for Claude Opus 5.5. It passes over that model with no error, and since no other fallback is left, the agent gets the refusal. The same skip can happen to Claude Sonnet 5.5 on a Claude Sonnet 5.6 thread.

To make the skipped model reachable, the agent sends the full conversation without `thread`. This request falls back, and Claude Opus 5.5 answers.

That step can affect later turns. An unthreaded request that falls back starts sticky routing, under which later create requests with `fallbacks` might go straight to the fallback model for about an hour. The earlier continue request could not have started it, because continue requests never begin or use this routing. In an organization or workspace with zero data retention or customer-managed encryption keys, sticky routing would not apply.

Next, the agent tries a create request with `model`, `fallbacks`, and the remaining parameters unchanged, the approach the SDK thread helper uses after a fallback. If Claude Opus 5.6 answers, the API stores the thread and continue requests resume. If Claude Opus 5.5 answers, nothing is stored and the agent repeats the full create request next turn. Sticky routing can make that happen on every turn.